**Observed Versus Envisioned: Intercom on Human Support Teams and Fin**

The Claude customer case study on Intercom makes several statements about human support staff who work alongside Fin, Intercom's Claude-powered AI agent for customer service. Some report what had happened, one looks forward, and others are an executive's description of the company's aims.

**What was reported as observed.** Intercom had already seen AI raise the role of support teams, according to the case study, by freeing them from repetitive tasks so they could do strategic work. Fergal Reid, VP of AI at Intercom, described the staffing side of this in the present tense. Companies that deploy Fin, he said, "don't do layoffs." In his account the customer service team "moves up the value chain," taking on things it could not do before.

**What was envisioned.** Intercom's picture of the future went a step further than moving staff to strategic work. The company foresaw support teams acting as strategic operators, people who enhance AI systems while keeping their attention on the most complex customer needs.

**How the two differ.** In the observed change, the AI alters what humans spend their time on. The envisioned role adds influence in the other direction, since humans would also improve the AI systems.

**How Reid framed the aim.** Reid said that with Claude, Intercom is "not just automating customer service" but "elevating it to truly human quality." He also said that Intercom builds product "at the very boundary of what's possible." These two quotations express Intercom's view of its own work and carry no figures.